**Q: Before I merge an edit to a Zoom plugin skill, what should I check about the folder and the metadata?**

The pre-merge maintenance checklist for the Zoom plugin in anthropics/knowledge-work-plugins has three items on this. Confirm that you are editing the correct skill or product folder. Keep `SKILL.md` as the entrypoint in every skill directory. Then verify that the frontmatter, the metadata block at the top of `SKILL.md`, is still accurate. That check covers `name` and `description`, along with any optional fields such as `triggers`, `argument-hint` or `user-invocable`. If your edit changes when a skill should be used, for example, the `description` needs to match.